A school district's communications team moved its design systems from standalone Claude Design (claude.ai/design) to Claude. The newsletter style, built by one staff writer, reached only her and two named colleagues. An Owner of the organization wants every principal to have it.

An Owner or Primary Owner can share a design system that isn't shared with everyone after the move. Since this Owner didn't create the newsletter design system, there is one step first: the staff writer who created it must invite him in the Share dialog at the highest access level. Once invited, he can share it.

Switching on the Organization-wide sharing setting isn't a shortcut. If that setting was off during the move, turning it on later doesn't share what already moved.